To save typing, a developer on a warehouse inventory assistant plans to paste one set of conditions into both places where her key's rules mention Anthropic's service. The sample doesn't use identical blocks.

In the sample key policy for customer-managed encryption keys (CMEK) on Claude Platform on AWS, the statement allowing `kms:Encrypt`, `kms:Decrypt`, and `kms:GenerateDataKey` carries two conditions:

```json
"Condition": {
  "StringEquals": {
    "kms:EncryptionContext:anthropic:compartment_uuid": ["<COMPARTMENT_UUID>"]
  },
  "ArnLike": {
    "aws:SourceArn": "arn:aws:aws-external-anthropic:*:<AWS_ACCOUNT_ID>:workspace/*"
  }
}
```

The `kms:DescribeKey` statement has only one:

```json
"Condition": {
  "ArnLike": {
    "aws:SourceArn": "arn:aws:aws-external-anthropic:*:<AWS_ACCOUNT_ID>:workspace/*"
  }
}
```

She replaces `<COMPARTMENT_UUID>` with the workspace's compartment ID and `<AWS_ACCOUNT_ID>` with the ID of the AWS account hosting her organization. Written this way, encryption and decryption are limited to the listed workspaces, and both statements are limited to workspaces in her account.